**Q: Besides the name, what can I configure on a service account in the Anthropic Terraform provider? I'd like to leave a note about what it's for.**

The `anthropic_service_account` resource has three optional arguments, and one of them suits your note. `description` is a String that holds optional free text. `deletion_protection` is a Boolean, `true` by default, that decides whether Terraform refuses to destroy or replace the service account. `organization_role` is a String for the org-level role, either "admin" or "developer", and it defaults to `developer`.

```terraform
resource "anthropic_service_account" "example_service_account" {
  name                = "ci-deploy-bot"
  description         = "Deploys from CI"
  deletion_protection = true
  organization_role   = "developer"
}
```

The name and the description above are sample values.